Domain adaptation through prompting means fitting a model to a new subject area by placing domain-specific context directly in the prompt. The model does not need to be retrained. The Claude documentation used as the knowledge base in the Claude Cookbook guide "Retrieval augmented generation" (July 2, 2024) presented this as a key advantage of prompting. The guide's recorded evaluation treated the point as essential: the Claude 3.5 Sonnet judge failed an answer that covered only operational benefits such as resource efficiency and speed.